# Self-check: four misreadings of Managed Agents events

Each claim below concerns the Claude Managed Agents session event stream, `GET /v1/sessions/{session_id}/events/stream`, used with the beta header `managed-agents-2026-04-01`. All four are false.

**Claim 1: "A phase ended event proves the phase succeeded."** A workflow run is background work launched by the session's agent, and its plan enters phases, each announced by `workflow_run.phase_started`. Every one of those gets a single `BetaManagedAgentsWorkflowRunPhaseEndedEvent` before `workflow_run.status_ended`. It fires when the plan leaves the phase and also when the run's end closes it. The event is silent on whether the work was finished and on the reason for leaving, so a success checkmark based on it is unjustified.

**Claim 2: "A workflow run error event always refers to an existing run."** `BetaManagedAgentsWorkflowRunErrorEvent` is also emitted when an error prevented a run from being created. For a run that ends with `result.type` set to `error`, expect the error event first and `workflow_run.status_ended` afterward with an identical `error`. An alerting system that reacts to both reports one problem twice.

**Claim 3: "Any client can supply results for agent-toolset tools."** `BetaManagedAgentsUserToolResultEvent` is sent by the client with the result of an agent-toolset tool execution, but it is valid on `self_hosted` environments only. Those are the environments where sandbox-routed tools are run by the client instead of the server.

**Claim 4: "A session transcript contains only user and agent turns."** `BetaManagedAgentsSystemMessageEvent` represents a system message in the middle of a conversation. Its system-role content joins the session as an appended turn with `role: "system"`, so a transcript viewer needs a way to render that role as well.